**Manual mode review of shell commands in Claude Desktop**

Manual mode in the Claude tab includes a review by the Claude API when Claude Desktop is version 19.28495.1 or later and the Claude API is the inference provider. The session asks the API to review Claude's shell commands and the sub-agents that Claude starts, even where `autoModeEnabled` is `false`. A scheduled task's runs are covered, and so is a chat where advanced file analysis is on. Every request from such a session describes the session, including details like folder paths and a user name. Claude Desktop has no setting that disables the review.